Priya manages IT for a 40-person design agency on the Claude Team plan. Claude Tag, the Claude app her colleagues address in Slack, is popular, but she wants only the account managers to use it, and she has been hunting for a setting that picks out one job function.

She won't find one on Team. Limiting Claude Tag by role requires an Enterprise plan, and Team plans have no role-level control. The only restriction available to her is the **Restrict to your organization** toggle. An Owner of the Claude organization turns it on at **Claude's access > Channels > Slack**, on the **Advanced** tab under **Access**. It limits use to Slack users who have a Claude account in the organization, though it doesn't always require sign-in in Slack Connect channels. To separate account managers from other account holders, the agency would need Enterprise.